**Is `/batch` a sixth way of running agents in Claude Code?**

It isn't counted as a coordination style of its own. `/batch` is a skill that packages two existing pieces: subagents, which are delegated workers inside your session, and worktrees, which are separate git checkouts. When you invoke it, Claude takes one large change and divides it among 5 to 30 subagents, each isolated in a worktree so that it edits its own copy of the files. The list of parallel approaches in Claude Code stays at five: subagents, agent view, agent teams, dynamic workflows, and projects.